"AI as an Engineering Leadership Multiplier," a claude.com webinar dated Oct 8, 2026 and featuring Sudheer Anne of Stripe, lists repeatable workflows among its learning goals. Its description says attendees will learn to identify recurring leadership tasks that can be turned into repeatable AI-assisted workflows, and it describes those workflows as ones that compound over time.